A small business that keeps its books in Xero goes through the same month-end close steps, and receives the same close packet, as one on QuickBooks. Xero models its data differently, though, so the data pulls and the "needs attention" indicator cannot simply be copied over. Anthropic's Small Business plugin covers that gap with a dedicated file in its month-end-prep skill, xero-reconcile.md, which sits beside quickbooks-reconcile.md in the anthropics/knowledge-work-plugins repository on GitHub.